**`strictPluginOnlyCustomization` with `mcp`**

`strictPluginOnlyCustomization`, with `mcp` in its list, configures Claude Code's "plugin servers only" pattern for MCP. It has three effects. Users can't add servers through `~/.claude.json` or `.mcp.json`. Skills-directory plugins stop loading as plugins. MCP servers that come from other plugins still load, so those plugins remain a working route for getting servers to users.